# Design Note: A Document Management System on MCP

The hands-on project in the Claude Academy course "Introduction to Model Context Protocol" is a document management system built with the Model Context Protocol (MCP) and its Python SDK. This note sorts the features of such a system by MCP primitive, using the rule that the model controls tools, the app controls resources, and the user controls prompts.

**Reading and editing documents: tools.** The project implements one capability for reading documents and another for editing them as MCP tools. Being tools, they are under the model's control.

**Direct data access: resources.** When the application itself decides to fetch data, a resource is the fitting primitive. This choice places a requirement on the client: resource reading in an MCP client needs proper MIME type handling, so that JSON content and text content are each processed according to their format.

**Formatting a document: a prompt.** Formatting is a common workflow, and MCP prompts exist to provide high-quality instructions crafted ahead of time for workflows of that sort. The prompt is user-controlled, so the person working with the documents chooses when it applies.

**Integration patterns.** Beyond the three primitives, the course examines two practical patterns: autocomplete functionality, and context injection for AI conversations.

| Feature | Primitive | Controller |
|---|---|---|
| Read or edit a document | Tool | Model |
| Access read-only data | Resource | App |
| Apply formatting instructions | Prompt | User |